To give people and agents one shared target, the health insurer Curative pays its human contracting staff on its agent's deals as well. The work is divided so that the agent receives cold outreach and paperwork while staff pick up warm leads over the phone. Anthropic reported on November 10, 2026 that productivity per person was about 2.5 times what it had been, and that headcount had risen from 45 to about 55 in the period since Curative launched that agent, Gwen.